Picture an agent in Claude Managed Agents that was created through the Anthropic Terraform provider and then changed by a later apply. That apply published a new version. A session that names the agent by ID alone now gets the newest one, while a session that also names version 1 remains on version 1. The number involved is the agent's `version` attribute, which starts at 1 and increases with every apply that changes the agent.